Faking Claude API responses with a handler function plugged in at the transport layer needs little migration work for the `anthropic` Python SDK 1.x. No `httpx2.alias_httpx()` call is required; that process-wide alias serves libraries that patch `httpx`. The client, transport, request and response types just have to come from the fork `httpx2`, which one import change delivers, turning the fake into an `httpx2.MockTransport`.

```python
import httpx2 as httpx  # was: import httpx

def handler(request: httpx.Request) -> httpx.Response:
    ...

fake = httpx.Client(transport=httpx.MockTransport(handler))
```